The list of certificate authorities (CAs) in use by a Claude Enterprise MCP tunnel comes from printing the CA fingerprint of every install. Stopped installs count, and so do installs that share a cluster or host. On Helm, use each install's own name and cluster context. On Docker Compose, use each install's own deployment directory. A host that was added to a deployment uses the CA of its first host.